**Q: I've used a few MCP connectors before and like to know the tool surface first. Once I add Open Targets to Claude, what can it actually call?**

The Open Targets connector, an interface to the Open Targets Platform for drug target discovery and prioritisation, gives Claude four tools. Its Claude marketplace listing names them as follows:

```
get_open_targets_graphql_schema
search_entities
query_open_targets_graphql
batch_query_open_targets_graphql
```

Three of the four have `graphql` in their names: `get_open_targets_graphql_schema`, `query_open_targets_graphql` and `batch_query_open_targets_graphql`. The last two names differ only by the `batch_` prefix. The remaining tool, `search_entities`, is the only one whose name mentions neither GraphQL nor Open Targets.